**Where's the image for the MCP tunnel `setup` service? My `.env` only lists a proxy image and a client image.**

There is no third image. In the Claude Enterprise MCP tunnel Compose file, `setup` reuses `PROXY_IMAGE` and swaps the entrypoint to `/setup`. It belongs to the `setup` profile and mounts the whole `data` directory:

```yaml
  setup:
    <<: *hardening
    image: ${PROXY_IMAGE:?}
    entrypoint: ["/setup"]
    command:
      - init
      - --api-url=https://api.anthropic.com
      - --output=dir:/data
      - --transport=relay
      - --tunnel-id=${TUNNEL_ID:?}
      - --tunnel-domain=${TUNNEL_DOMAIN:?}
      - --skip-token
      - --register-ca
    volumes:
      - ./data:/data
    profiles: ["setup"]
```

`*hardening` refers to the security settings shared by all services in the file, and the ID and domain come from `.env`. This component can create the proxy's certificate authority (CA) and server certificate and add the CA through the tunnel certificate API, which is in beta.